The two-person team behind a garage-sale pricing app opened their Claude API organization last week. Their limits are smaller than the standard ones, and one of them drafts an email asking whether the account was flagged and what must be sent in to lift the restriction.

A low starting point is normal for new organizations and for organizations with limited usage history, which may begin in the Evaluation tier. That usage tier has limits below the standard ones while account history is established. These starting limits are part of how Anthropic prevents fraud and abuse.

The starting limits increase automatically as the organization builds usage history. The team can keep developing within the current numbers and check the Rate limits page in the Claude Console (`platform.claude.com/spending/rate-limits`) to see the tier and limits that apply now.